Halfway through a long afternoon in Claude Code, Noor, a data engineer, keeps losing track of which folder she is in, how much context is left and what the session has cost so far. She would like those details always in view, in a style that resembles the shell prompt she tuned years ago.

Claude Code's `/statusline` command is made for this. It generates a custom status line based on your `.bashrc` or `.zshrc`, the shell configuration files for bash and zsh. Noor uses zsh, so hers draws on `.zshrc`. She runs:

```
/statusline
```

The status line can show the model, the directory, the remaining context, the cost, or anything else. Noor chooses directory, remaining context and cost, which are the three things she kept losing sight of.